**My tunnel is up. How do I call the server from a normal Messages request?**

*Is there some special tunnel parameter I've overlooked?*

Use the MCP connector, the Messages API feature for calling remote Model Context Protocol (MCP) servers. It also reaches private servers exposed through an MCP tunnel (research preview on Claude Platform). The request follows the standard connector format, and only the `url` is tunnel-specific. In Python:

```python
client = anthropic.Anthropic()

response = client.beta.messages.create(
    model="claude-opus-5-6",
    max_tokens=1000,
    messages=[{"role": "user", "content": "Use the hello tool to greet tunnel."}],
    mcp_servers=[
        {
            "type": "url",
            "url": "https://echo.YOUR_TUNNEL_DOMAIN_HERE/mcp",
            "name": "echo",
        }
    ],
    tools=[{"type": "mcp_toolset", "mcp_server_name": "echo"}],
    betas=["mcp-client-2025-11-20"],
)
```

The host is `<subdomain>.<your-tunnel-domain>`, and the path depends on your MCP server. Make the request in the workspace where you created the tunnel.